**Q: Does `product_feedback_enabled` tell me whether members can rate Claude's replies?**

No, ratings have their own field. In the Claude Compliance API response of `GET /v1/compliance/organizations/{organization_id}/settings`, check `claude_ai_feedback_collection_enabled` to see whether members can rate Claude's responses. `product_feedback_enabled` covers something else: whether the organization allows members to share product feedback with Anthropic and to receive user research invitations. Its admin label depends on where you look. Claude Team and Enterprise call it "Product feedback and research", while the Claude Console calls it "Product feedback". A true value is also not a promise that feedback goes through, because it can be blocked for other reasons, a customer-managed encryption key being one example.